Code that calls AI, receives structured data checked against a schema, and then chooses its next step from that data forms a loop in the Claude Agent SDK email-agent demo (anthropics/claude-agent-sdk-demos). A single TypeScript listener, meaning a file that handles email events, is not limited to one such call: it may start several Claude subagents with `context.callAgent()` when the work requires it. The demo names this arrangement the recursive pattern.